About a minute is how long it takes to get an API key for one of the web-reading plugins in the Claude marketplace, going by its listing, and the key is free. The signup address is https://lyrenth.com/signup. It belongs to Lyrenth, the plugin whose tools `read_url` and `read_urls` return public web pages as clean Markdown.